In a ticket-resale app, the web framework turns every incoming JSON request into a Java object before the handler sees it. To check that a notification from the pricing agent is authentic, the developer converts that object back into a string and passes it along.

That round trip is the wrong input for Claude Managed Agents webhooks, the HTTP requests that deliver events to your server. The Java SDK's `client.beta().webhooks().unwrap`, in the `beta()` namespace, checks the signature and timestamp, and its `body` must be the request body exactly as received, never a re-serialized copy. The handler should capture the raw body and leave parsing to `unwrap`, which returns the event or throws `AnthropicWebhookException`.

```java
var webhookEvent = client.beta().webhooks().unwrap(UnwrapWebhookParams.builder()
    .body(rawBody) // untouched request body
    .headers(Headers.builder().putAll(requestHeaders).build())
    .build());
```

`requestHeaders` is a `Map<String, List<String>>`.